**Decision Guide: Picking an Accounting Skill in the Finance Plugin for Claude**

Use the task in front of you to choose among five of the skills in the Finance plugin for Claude.

**You need to record an entry.** Two skills prepare journal entries with proper debits and credits. Choose journal-entry for entries with supporting detail when booking month-end accruals (AP, meaning accounts payable, plus payroll and prepaid), recording depreciation or amortization, or posting revenue recognition. Choose journal-entry-prep for entries with supporting documentation for month-end close, such as accruals, prepaid amortization, fixed asset depreciation and payroll entries.

**You need to check a balance against another record.** The reconciliation skill compares general ledger (GL) balances with subledgers, bank statements or third-party data. It fits bank reconciliations, GL-to-subledger reconciliations and intercompany reconciliations.

**You need a statement.** For an income statement, balance sheet or cash flow statement, the financial-statements skill applies. Its statements carry period-over-period comparison and variance analysis. Typical occasions are preparing a monthly or quarterly P&L (profit and loss statement) and closing the books.

**You need to explain why a number moved.** The variance-analysis skill decomposes financial variances into drivers, adding narrative explanations and waterfall analysis. It is meant for budget vs. actual analysis, period-over-period changes, and revenue or expense variances.

Whichever skill you pick, the plugin's listing says qualified financial professionals should review the output before it goes into reporting or filings.